`results.jsonl` and `traces/<id>_rep<k>.json` are the files that the report builder needs in every variant directory of a `/claude-api build-eval` eval. A variant is one version of the Claude app under test, such as `baseline` or `v1`. The eval runner, which executes the app against each input, writes both the results file and the traces. An eval that has only a `baseline` variant needs nothing beyond `results.jsonl` and `traces/`.